# Glossary: five terms for Claude model versioning

**Pinned version.** A Claude model ID names one version of a model. Put the ID in an API request and the underlying model stays the same for as long as that ID exists. The promise attaches to model IDs, and it does not extend to the convenience aliases that the Claude API accepts for some earlier models.

**Dated ID.** Models released before the Claude 4.6 generation carry a snapshot date at the end of their Claude API ID. The pattern is `claude-{name}-{major}-{minor}-{YYYYMMDD}`, and `claude-haiku-4-5-20251001` is an instance of it.

**Alias.** The Claude 4.5 models can also be called on the Claude API by a shorter name, such as `claude-haiku-4-5`. An alias resolves to the newest dated snapshot of its minor version. It is a pointer, so the pinning guarantee does not apply to it.

**Dateless ID.** From the 4.6 generation onward, an ID such as `claude-sonnet-4-6` has no date. It resembles an alias but is not one. It is the canonical ID for its release and maps to one fixed snapshot, and it never routes to whichever version is latest or performs best. As a result, `claude-haiku-4-5` and `claude-sonnet-4-6` share a shape while differing in kind: the first is an alias and the second is the snapshot itself.

**Serving infrastructure.** This term covers the components that surround the model weights, including the request router, the safety classifiers and the sampling logic. Weights are fixed per model ID, but these components can change over time, and an update occasionally causes minor differences in observable behavior. When a model ID that had been stable starts behaving differently, an infrastructure update is the most likely explanation.